The options object of `useSession`, the session lifecycle hook in `@zoom/videosdk-react`, accepts six settings. `disableVideo` and `disableAudio` concern the two kinds of media, `language` takes a value such as `"en-US"`, and `dependentAssets` takes one such as `"Global"`. `waitBeforeJoining` is a delay before auto-joining, while `endSessionOnLeave` decides whether the Zoom session ends when the host leaves.

```tsx
{
  disableVideo: false,
  disableAudio: false,
  language: "en-US",
  dependentAssets: "Global",
  waitBeforeJoining: 0,     // Delay before auto-joining
  endSessionOnLeave: false, // End session when host leaves
}
```